**Hard stops in the `supplier-quote-request` skill**

Claude for Manufacturing is a plugin in the GitHub repository anthropics/claude-plugins-official, published as a reference implementation that is not actively maintained. One of its skills, `supplier-quote-request`, spends most of its effort assembling a quote package for a supplier and reporting what is missing from it. Two conditions are treated differently. They are hard stops, meaning that they block the work, and the skill's reference file says that no amount of user insistence converts them into a warning.

The first is a revision mismatch. The revision held in the document library must match the revision on the item master, the part's record in the plant's ERP (enterprise resource planning) system. When the two disagree, the skill tells Claude to stop. The skill calls sending a supplier the wrong revision "the classic and expensive error this skill exists to prevent." The expense comes from delay, because nothing goes wrong for months. The supplier quotes the drawing it received, wins the business, tools up, and ships parts that match its own print but not the buyer's. A lucky plant learns of the error at first article, and an unlucky one learns of it at the customer.

The second is restricted data. Technical data that falls under ITAR or EAR, is export-controlled, or is otherwise restricted must not be assembled into an outbound package without an explicit gate.

By the skill's reasoning, these two conditions share a property: the harm lands somewhere other than where the mistake was made. One falls on a supplier who built to the wrong print, and the other becomes a compliance exposure that the plant carries. Neither is visible until much later. Every other finding goes on the missing-items list, where the user decides what to do.